Users of Rafael's web-based coding assistant complain that Claude sits idle while a long test suite runs. In the interactive terminal he would press Ctrl+B, and he wants a button in his own interface that does the same.

The TypeScript Agent SDK exposes this as the `Query` method `backgroundTasks(toolUseId?)`. It moves the running Bash commands and subagents that the turn is waiting on to the background. The optional argument sets the scope: with the `toolUseId` of a tool call, only the Bash command or subagent started by that call is backgrounded, and without it every foreground task is.

```typescript
await q.backgroundTasks(toolUseId); // one tool call's task
await q.backgroundTasks();          // every foreground task
```

The method requires TypeScript SDK v0.2.139 or later. If background tasks are disabled for the session, the promise rejects and nothing is backgrounded.